A purchasing manager at a furniture maker is sizing up two possible suppliers. She wants to see what is publicly said about each company, read their own pages closely and put the accounts next to each other.

The Parallel Search plugin in the Claude marketplace covers those three steps. Its listing says: "Search the web, read specific pages, and compare sources side by side." She could search for each supplier, have particular pages read and then ask for a comparison.

Company research is one of the uses the listing suggests, along with image search and a web research report with citations. Access differs among them: Search, Fetch and fast image search work without a Parallel account, subject to usage limits, while Research and advanced image search require sign-in.